Managing an organization from code is a different task from sending messages to a Claude model. On Claude Platform, a developer who sends messages looks at methods such as `ant auth login`, Workload Identity Federation or a Developer API key. A developer who manages the organization works through the Admin API or the Compliance API, and the credentials for that work are Admin API keys and tokens.